**Making a valuation model readable to someone else**

A discounted cash flow (DCF) model is usually read by people who did not build it. Several rules in the dcf-model skill, published in the model-builder plugin of Anthropic's anthropics/financial-services repository, concern what such a reader finds on opening the workbook.

One group of rules covers construction. Claude builds the Excel file with openpyxl, a Python library, and writes formulas instead of hardcoded values, following the formula and formatting conventions of the xlsx skill. Font color marks the role of each cell: blue identifies an input, black a formula, and green a link to another sheet. Fill color is treated differently. During construction it is applied only on the user's request or when specific brand guidelines are supplied.

A second group covers documentation, with four practices. All assumptions are documented, including the reasoning behind key inputs. Data sources are cited, so the origin of each data point is noted. Any non-standard approach in the methodology is explained. Areas with limited visibility are highlighted as uncertainties.

The third group is quality control, again four practices. Calculations are cross-checked by verifying the math in multiple ways. Assumptions are stress tested through sensitivity analysis to see whether the model is robust. Someone else checks the formulas in a peer review. Versions are saved as the work progresses.

Human review is also the stated position of the repository as a whole: its README says the agents draft analyst work product for review by a qualified professional and that every output is staged for human sign-off.